When nested namespace creation fails during Linux sandbox setup in Anthropic Sandbox Runtime (srt), the outcome is an abort, and nothing runs without that isolation. When creation succeeds, the process that holds PID 1 inside the nested namespace cannot be attached to with `ptrace`, because it has set `PR_SET_DUMPABLE=0` on itself. Both behaviours belong to the same component, the `apply-seccomp` binary that installs srt's seccomp filter.